**Q: I have an old `.claude.json` with `allowedTools` and `env` in it. What happened to those options, and where should they go?**

They belong in `settings.json`. Claude Code 2.0.8 removed four config options from `.claude.json` that had already been deprecated:

- `allowedTools`
- `ignorePatterns`
- `env`
- `todoFeatureEnabled`

The release notes for 2.0.8 tell users to configure these in `settings.json` instead, so check your old file for all four options, including the two you didn't mention. Separately, the same version added drag-and-drop support for files and folders in the IDE chat.